A research lab is staging a new literature-gathering agent, and its tools keep asking for access to hosts they cannot yet reach. The lab's engineer wants to know what answers those requests.

In the openshell-policy reference of anthropics/claude-quickstarts, such a request is a proposal, sent from an NVIDIA OpenShell sandbox while proposals are on in the Discover phase. The command `agentpolicy grow` is the reviewer service. It runs on the sandbox host and decides each pending proposal, with `openshell-prover` proving that the candidate stays inside the signed ceiling, the most access that kind of agent may hold.

An optional judgement step adds a reviewer agent. This is a Claude Managed Agents session with no worker and one custom tool, `decide`. In `claude` mode each in-ceiling proposal costs a reviewer session, and the threat model does not count grow as a control against injected instructions.